**Porting a Claude token budget from Python to Java, PHP, C# or Go**

A developer who moves an agent loop between SDKs needs new spellings for the setting that tells Claude how many tokens the loop may spend. In Java and PHP the names are camelCase: `taskBudget` goes inside `outputConfig`, and its total is `taskBudget.total`. C# and Go capitalize the first letter too, so `TaskBudget` goes inside `OutputConfig` and the total is `TaskBudget.Total`. Each corresponds to Python's `task_budget` within `output_config`, the beta task budgets feature of the Messages API, enabled on supported models by the `task-budgets-2026-03-13` header.